**`thinking_dropped` entries on the third turn**

`thinking_dropped` is the `input_transformations` type the Claude API uses for a thinking block it dropped. Consider three turns on `claude-opus-5-6` with the beta header `thinking-binding-controls-2026-08-01` and `prefix_mismatch_behavior: "drop_block"`, where only request three adds a `system` prompt. Printing each entry's type, path, and reason from the third response gives:

```text
thinking_dropped messages.1.content.0 prefix_binding_mismatch
thinking_dropped messages.3.content.0 prefix_binding_mismatch
```

Fewer entries appear if the model skipped thinking on a turn. Swap in `"error"`, and the third request gets the 400 error instead.